Testing an expense-claims web app means attaching a sample receipt to its form again and again. Olumide, a QA tester, has Claude click through the pages in the Code tab's built-in browser in Claude Desktop, but has been attaching each file himself.

On third-party (3P) deployments like his employer's, Claude Desktop v19.39161.1 (2026-12-17) added file uploads to that built-in browser. Where the `builtinBrowserEnabled` setting is on, Claude could from then on put a file from the computer into a web page's upload field, so Olumide can ask Claude to attach the receipt itself.

His administrator should know the reach of this addition. In Auto mode, most uploads go without asking, even files from outside the session's folder. To limit the files that Claude can upload, the administrator sets `allowedWorkspaceFolders`.